On Monday a sales director asks legal what a reseller contract looks like after years of edits. On Tuesday he needs only the current indemnity wording from the same contract. The two questions call for different outputs.

The amendment-history skill, in the commercial-legal plugin of Anthropic's claude-for-legal repository, handles them with two modes. Mode 1 is a summary of all changes and runs when no specific provision is mentioned. Its triggers include "what changed", "summarize amendments" and "what does this contract look like now", which covers Monday's request. Mode 2 is a provision trace, which follows one clause to its controlling language, and it runs when a clause or topic is named. Phrases such as "where's the [clause]", "how did [term] change" or "find the indemnity" set it off, matching Tuesday's request.